**Q: I spotted a typo in the docs for the `ant` command-line tool. Where do those docs live, and how do I get it fixed?**

The documentation for `ant`, the official CLI for the Claude Platform, is published at platform.claude.com/docs/en/api/sdks/cli. That address appears in the CONTRIBUTING.md file of the GitHub repository anthropics/anthropic-cli, which also names the route for proposing edits: open an issue. For your typo, then, file an issue that describes what is wrong and what the text should say. The same route applies to any other change you would like to suggest for the CLI documentation.